A complaint arrived this morning, and Nadia, an in-house lawyer at a logistics company, wants it on the books next to the other disputes she tracks. She would rather not build a record by hand.

The litigation-legal plugin in Anthropic's claude-for-legal GitHub repository has a skill for this job, called `matter-intake`. Its purpose is to bring a new litigation matter into an in-house counsel's portfolio. Nadia can run it as a slash command and add the matter's name as an optional argument:

```
/matter-intake Acme v. Us 2026
```

The name can be left off, since the argument hint reads `[optional matter name]`. The skill is also meant for use when the user says "new matter" or "intake this matter", or otherwise wants to add a matter to the portfolio. It then asks its uniform intake questions and writes the matter's records.